`isError: true` in an MCP tool's result does not by itself stop anything when the tool was called by a Claude Code `mcp_tool` hook, the handler type that calls a tool on an MCP server. The hook produces a non-blocking error, and execution continues. Setting `onFailure` to `"block"` on the hook changes this so that the action is blocked.

```json
{
  "type": "mcp_tool",
  "server": "my_server",
  "tool": "security_scan",
  "onFailure": "block"
}
```